**Personal Finance and scheduled tasks**

*I linked my accounts through Personal Finance in Claude, and I'd love a summary of them every Sunday evening without having to ask. Since scheduled tasks can use my connected apps, this should work too, right?*

It won't work. Claude scheduled tasks can't use the accounts you've linked through Personal Finance, so a Sunday task would have no access to them. The general rule you're thinking of is real: a cloud task created from a conversation can use the connectors on your account, apart from tools you turned off in that conversation. Personal Finance linked accounts are a stated limit on what scheduled tasks can use. The support article "Use Personal Finance in Claude" at https://support.claude.com/en/articles/18185620-use-personal-finance-with-claude has the details.